Checking TRES Finance prices against external sources, comparing them across platforms, tracking down a fiat value discrepancy, or showing auditors the exact pricing used are jobs that the tres-report-advisor skill (TRES Finance plugin for Claude Code) assigns to the Asset Fiat Values report, API type `DAILY_ASSET_PRICING`. When a row there shows Price Source = "manual", a user overrode that price.